`anthropic_beta_tunnel_certificate`, the Anthropic Terraform provider's data source for a CA certificate attached to a tunnel, does not list access rules of its own. Its documentation says that the API accepts the same credentials and organizations as for `anthropic_beta_tunnel`. Whichever credentials and organizations the API allows for `anthropic_beta_tunnel` are therefore the ones it allows when you read a tunnel certificate through this data source.